**What does the Python call for removing a Slack channel from Claude Tag look like, and which key does it need?**

Put an Enterprise Admin API key in the `ANTHROPIC_API_KEY` environment variable, then pass the channel's `slch_` ID to the delete method in the Python SDK:

```python
client = anthropic.Anthropic()

deleted = client.beta.organization.claude_tag.slack_channels.delete(
    "slch_011CZkZmRt4vNq8sHbYw2KdX"
)

print(deleted.slack_channel_id)
```

The returned object's `slack_channel_id` attribute holds the ID of the channel that was removed, which is what the last line prints. Substitute your own channel's ID for the sample one. The removal can't be reversed, and the API usually refuses it while Claude is on in the channel. The Claude Tag API is in beta and restricted to Claude Enterprise organizations.